Lucas, a student building a file-organizing project for a course, needs to reach a rename option that his file manager shows only after the secondary mouse button is pressed on an icon. In the Claude API's beta Messages API, the computer toolset covers this with the `right_click` action, whose input type is `BetaComputerRightClickInput`. The input's description is: "Click the right mouse button at the specified (x, y) pixel coordinate, or the current cursor position if `coordinate` is omitted." That gives Lucas two cases to implement. When the input names a pixel coordinate, the right button is clicked at that point. When `coordinate` is left out, the click happens where the cursor already rests, so the pointer must be on the icon at that moment.